**Plugin `name` and the other manifest-derived fields**

The `name` of a Plugin made with Create Plugin (`POST /v1/organizations/plugins`, Claude Plugins API, Claude Enterprise only) is taken from the uploaded manifest, `.claude-plugin/plugin.json`. So are `display_name`, `description` and `manifest_version`. A `name` can be up to 64 characters long and may use lowercase letters from any alphabet, digits, and hyphens. Uppercase letters, spaces, underscores, and other punctuation are rejected.